**We're an AWS shop. I assume that wherever Claude Fable 5.2 runs, its fast mode runs too?**

The two lists differed at launch on November 9, 2026, and the gap was AWS. Claude Fable 5.2 was available on six platforms:

- the Claude API
- Amazon Bedrock (`bedrock-runtime`)
- Claude Platform on AWS
- Claude Models on Google Cloud (Anthropic managed)
- Claude Models on Google Cloud (Google managed)
- Claude in Microsoft Foundry

Fast mode, which gave up to 2.5x faster output at premium pricing in Messages API requests, was listed for four. These were the Claude API, both Claude Models on Google Cloud offerings, and Microsoft Foundry, where it came as a separate deployment. Neither Amazon Bedrock nor Claude Platform on AWS appeared in the fast mode list.